**Code review: a sentence-based chunker for a RAG pipeline (Python)**

This change adds the function that splits documents into chunks for Retrieval Augmented Generation (RAG). It matches the version taught in the Claude Academy course "Claude with Amazon Bedrock".

```python
import re

def chunk_by_sentence(text, max_sentences_per_chunk=5, overlap_sentences=1):
    sentences = re.split(r"(?<=[.!?])\s+", text)
    chunks = []
    start_idx = 0

    while start_idx < len(sentences):
        end_idx = min(start_idx + max_sentences_per_chunk, len(sentences))
        current_chunk = sentences[start_idx:end_idx]
        chunks.append(" ".join(current_chunk))

        start_idx += max_sentences_per_chunk - overlap_sentences

        if start_idx < 0:
            start_idx = 0

    return chunks
```

**Stakes.** Chunking is among the most critical parts of a RAG pipeline. A weak strategy pushes irrelevant context into prompts and can yield entirely wrong answers, so this code should be judged on whether its chunks stay semantically coherent and are useful once retrieved.

**Splitting.** The regular expression breaks the text at whitespace that follows a period, exclamation mark or question mark. Up to five sentences, by default, are then rejoined with spaces. For most prose this balances context and meaning well.

**Overlap.** The index moves forward by `max_sentences_per_chunk - overlap_sentences`, which is four with the defaults, so the next chunk repeats one sentence. The same idea is used in size-based chunking, where each chunk includes some characters from neighboring chunks to protect information at the boundaries. Duplication results, and the improved context usually makes it worthwhile.

**Concern.** Sentence-based chunking can struggle with code or technical documents that use periods in unexpected ways, since the pattern treats any period followed by whitespace as a sentence ending. Please confirm that the input here is prose.